**Q: On my Windows PC, Claude Desktop gives a "Host needs the OpenSSH client" type of card, and the connection test says "Host key can't be checked." We don't use a jump host, so what else causes this?**

A missing `ssh-keygen.exe` can. Claude Desktop's built-in SSH client needs to run `ssh-keygen` to check a host's key. On a Windows device without the program, the failure can show up as "SSH host key verification failed", but it can also appear as a "Host needs the OpenSSH client" card, with "Host key can't be checked" in the connection test.

To look for it, open a new Command Prompt or PowerShell window as the user who runs Claude Desktop and run:

```text
where.exe ssh-keygen
```

If `sshClientPath` is set, also look beside the program that it names.